A team that settled on `medium` effort for Claude Opus 5.5 or Claude Fable 5.1 cannot assume that `medium` produces the same amount of thinking on Claude Fable 5.2. The ordering holds, so `high` still ranks above `medium`, yet how much thinking each level brings can vary between models. The fix during migration is to test the levels again on the new model, that is, to rerun the effort sweep.